Halfway through building a database add-on, a freelance programmer has to close his laptop and catch a train, and the session ends. He does not want to repeat the earlier work from the beginning. The `vsql-extension-builder` skill in the VillageSQL Skills plugin, which builds extensions for VillageSQL (MySQL with extensions), provides a one-word way back:

```
resume
```

Saying this at any point picks the workflow up from the last completed gate after a session interruption. Gates are the strict quality checkpoints attached to the phases of the skill's 7-phase workflow. The restart point is the most recent gate that was completed, so he continues from there instead of starting again at Phase 0.